A picture that is already on the web can reach Claude by its address, with no encoded data in the request. The Python example gives `claude-opus-5-6` a user message with the image block first and the prompt second. Setting the source's `type` to `url` selects this method in the Messages API. Amazon Bedrock and Google-managed Claude Models on Google Cloud accept base64 only, so it does not apply there.

```python
image_block = {
    "type": "image",
    "source": {"type": "url", "url": "https://platform.claude.com/docs/images/vision-example.jpg"},
}

client = anthropic.Anthropic()
message = client.messages.create(
    model="claude-opus-5-6",
    max_tokens=1024,
    messages=[{"role": "user", "content": [image_block, {"type": "text", "text": "Describe this image."}]}],
)
```